**Q: "Technical debt" always sounds abstract to me. Are there concrete examples of what it stops a business from doing in particular industries?**

Anthropic's Code Modernization Playbook offers three. Financial services organizations, it says, struggle to implement real-time fraud detection on batch-processing systems. Healthcare providers cannot meet interoperability mandates with siloed databases. Retailers face customer data protection requirements that their legacy architectures were never designed to support. The playbook presents all three as results of technical debt, and each pairs a demand on the business with an older system design that stands in its way. They appear in the chapter on three trends blocking digital transformation.